**Q: Freeform breakout, Agent SDK workshop: calendar file name and format?**

The file is `calendar.json`, and the `schedule` tool category reads it. Put it in `02-breakouts/freeform/data` of anthropics/agent-sdk-workshop, Anthropic's Agent SDK workshop. The content is a JSON array of entries:

```json
[{"date": "YYYY-MM-DD", "time": "HH:MM", "title": "...", "attendees": ["..."], "notes": "..."}]
```

Date and time are separate fields: `date` follows `YYYY-MM-DD` and `time` follows `HH:MM`. Each entry also carries a `title`, a `notes` string, and `attendees`, which is an array of strings. The data directory is empty to begin with, so you need to add the file yourself when you enable `schedule`.